Museum educator Caleb is preparing five presentations for school visits in a single task, and he has clicked the same confirmation for each new one. He works with Slides in Claude Desktop on third-party (3P).

The option he needs is **Allow for this task**, available in version 20.3155.0 or later. It is offered when Claude, in a task, asks to create a design or a deck, to save one, or to upload a file to one. After Caleb chooses it, Claude doesn't ask again in that task for the same kind of change to any of his designs and decks, so approving one creation this way covers the remaining presentations.

The choice has limits. For example, Claude still asks about a file in a connected folder that is named like a file of passwords or keys.